**Request body of `POST /v1/organizations/invites`**

The body of the Claude API's Create Invite request has three parameters. `email` is required and is a string in email format. `role` is also required, and its possible values are `billing`, `claude_code_user`, `developer`, `managed` and `user`. Not every organization accepts all five, because the accepted values depend on the organization type. `rbac_group_ids`, an array of RBAC group IDs, is optional.

```json
{
  "email": "user@example.com",
  "role": "user"
}
```